Halfway through a documentary script, the producer's drafting agent finds its outline changed. A helper agent that was only supposed to look up historical dates had edited the file.

This can happen because all agents in a Claude Managed Agents multiagent session (beta) share one container and filesystem, even though each runs in its own thread, a context-isolated event stream. The fix is a read-only researcher. Disable everything in `agent_toolset_20260401` through `default_config`, then enable five tools: `read`, `glob`, `grep`, `web_fetch` and `web_search`.

```python
worker = client.beta.agents.create(
    name="Web researcher",
    model="claude-haiku-5-5",
    system="Answer exactly the question you are given and report findings with sources.",
    tools=[{
        "type": "agent_toolset_20260401",
        "default_config": {"enabled": False, "permission_policy": {"type": "auto"}},
        "configs": [{"name": n, "enabled": True} for n in ("read", "glob", "grep", "web_fetch", "web_search")],
    }],
)
```

This Python SDK agent can read shared files and search the web, with every other tool off. It keeps this tool set when another agent delegates to it, because each thread uses its own agent's configuration.